A small studio in Lisbon has been invited to pitch for a retailer's website rebuild, with a user research phase attached. Inês, its founder, designs well but dreads writing the document that explains the job to the client.

Automations.app's Proposal & eSign Proposals plugin, available in the Claude marketplace, has a component for her field called `creative-and-digital-proposals`. The plugin's listing describes it as writing client proposals for design, UX, web builds, IT, cybersecurity, CRM, software, and other digital services. Her pitch falls under two of those named areas, web builds and UX. If the retailer later asks the studio to quote for a CRM project or custom software, those proposals belong to the same component, which is one of six included in the plugin.